**Q: I'm new to this. If I use the display skill in the Amazon Ads Optimizer – Automations.app plugin, what does it look at, and what do I get back?**

The skill is called `amazon-ads-display-review`, and it is one of 12 Amazon Ads skills in the Amazon Ads Optimizer – Automations.app plugin on the Claude marketplace. According to the listing, it reviews Amazon display campaigns along three lines: goal, audience and attribution.

Besides the review, the skill suggests optimization tests. The listing qualifies those tests with a specific word, saying the skill will "suggest non-mutating optimization tests." You can therefore expect a review of your display campaigns together with suggested tests of that non-mutating kind.